**The organization's default environment**

The organization's default environment for Claude Code cloud sessions is chosen by Owners on Team and Enterprise plans at claude.ai/admin-settings/claude-code. This choice is separate from creating a shared environment or sharing a personal one. In the Desktop app, the mobile app and at claude.ai/code, the organization default fills the environment selection when a member hasn't picked one.